**Can Claude look up Medicare coverage policy, and if so, which kind?**

Yes, through the CMS Coverage Connector, which the Claude marketplace lists under the name "CMS Coverage". The connector gives Claude access to the CMS Coverage Database, specifically to Medicare Part B coverage policies. Those policies include two types of determination: National Coverage Determinations, abbreviated NCDs, and Local Coverage Determinations, abbreviated LCDs. The marketplace listing describes the scope as Part B, so that is the part of Medicare to expect from this connector. The listing sums up its purpose in one line, "Access the CMS Coverage Database", and offers an "Add to Claude" button.